# Account tasks that start with a slash in the Claude Code VS Code extension

The prompt box at the bottom of the chat panel in the Claude Code extension for VS Code takes more than questions for Claude. A leading `/` gives access to account and usage functions, two of which are described here.

## Seeing what you have used

Entering `/usage` opens a dialog with either your plan usage or the cost of a session. Which figures it holds is decided by the way you signed in.

| How you signed in | What the `/usage` dialog shows |
|---|---|
| A claude.ai subscription | Bars for your plan limits, with a breakdown of what counts against those limits |
| A sign-in that has no plan limits, such as an API key or a third-party provider | The cost and token usage of the current session |

A third-party provider here means Amazon Bedrock, Google Cloud's Agent Platform, or Microsoft Foundry. Plan usage bars need a claude.ai account, so they aren't available on those providers.

## Reaching the gateway sign-in screen

An organization may run its own Claude apps gateway for access to Claude, and signing in to it from the chat panel requires Claude Code v2.1.316 or later and a gateway URL already set on the computer. If an open conversation occupies the chat panel where the sign-in screen would be, typing `/` and selecting **Sign in to Cloud gateway** leads to that screen. **Switch account** is the fallback whenever the gateway entry is absent from the list.